Keeping the SDK secret out of client-side code is the reason token generation belongs on the server in a Zoom UI Toolkit app. Even with a prebuilt interface, the toolkit requires a Video SDK JWT, a JSON Web Token, and that token should be created only server-side. The rule comes from the step titled "Confirm Token Source" in the UI Toolkit 5-Minute Preflight Runbook, part of the partner-built Zoom plugin in anthropics/knowledge-work-plugins.